**Someone building a retry handler asks:** "If I cancel a subagent in Claude Managed Agents while three of its tool calls are still awaiting my answer, what ends up recorded for those calls? Are they just dropped?"

**Expert reply:** They are closed rather than dropped. A child thread with unanswered calls is blocked on `requires_action`, and a `user.interrupt` against it gives each pending call an error tool result with this text:

```
"Tool execution was interrupted before completion. Please retry."
```

All three of your calls would carry it. Seeing that string tells you the call was cut short by an interrupt. This holds for ordinary child threads in a multiagent session (beta); the threads of a dynamic workflow run follow separate interrupt rules.